**Telling browser tool calls apart in the Claude Messages API**

Code that handles browser actions in the Claude Messages API can rely on one common structure. Every such call has `type: "tool_use"` (the default value), `toolset_name: "browser"`, a `caller`, and a string `id` limited to letters, digits, underscores and hyphens by the pattern `^[a-zA-Z0-9_-]+$`. What varies is the fixed `name` and the action-specific `input`. The pairs below map a `name` to its block type:

```
"middle_click"  BrowserMiddleClickToolUseBlock
"mouse_move"    BrowserMouseMoveToolUseBlock
"navigate"      BrowserNavigateToolUseBlock
"new_tab"       BrowserNewTabToolUseBlock
"read_console"  BrowserReadConsoleToolUseBlock
```